To see what Claude's script printed after every tool call it made has been answered, look for four fields in the Claude API response: `stdout`, `stderr`, `return_code` and `content`. In programmatic tool calling, where the script invokes your tools under `code_execution_20260120` or a later version, these fields sit together in an object of type `code_execution_result`. That object is itself the `content` of an outer block, whose `tool_use_id` carries the code execution's ID, such as `srvtoolu_xyz789`. The outer block, returned once the code finishes, has the type `code_execution_tool_result`.